**Code review: additions to a project's Claude Code settings**

A pull request adds these keys to `.claude/settings.json`, the project-level settings file for Claude Code:

```text
deniedMcpServers
disableClaudeAiConnectors
disableAllHooks
disableArtifact
defaultShell
bashOutputMaxChars
bashEditDiffEnabled
```

**Approved.** `deniedMcpServers` blocks particular MCP servers, matched by URL, command, or name, and `disableClaudeAiConnectors` keeps Claude Code from fetching claude.ai connectors. Any settings file accepts them, so the project file is fine. The same is true of `defaultShell`, which picks Bash or PowerShell for commands typed with the `!` prefix, and `bashOutputMaxChars`, which sets how much of a successful command's output reaches Claude inline.

**Question on `disableAllHooks`.** The location is valid, but the effect is broader than the name. Along with hooks, it switches off a custom status line and a custom `@` file suggestion command. Please confirm that losing all three is intended.

**Change requested on `disableArtifact`.** This key is deprecated. The current way to turn the Artifact tool off is `enableArtifact`:

```json
{
  "enableArtifact": false
}
```

A `false` in any file turns the tool off, and no other file can turn it back on, so the team should agree before merging.

**Change requested on `bashEditDiffEnabled`.** This key records the files that changed while a Bash command ran, in every permission mode. Its scope is user or managed settings only. Remove it from the project file and set it in `~/.claude/settings.json` or ask the administrator to deploy it.